A developer building a Model Context Protocol (MCP) server has to give clients a way to reach the metadata that lists its authorization servers. One option is to publish that metadata at an RFC 9728 well-known URI. The other is to answer with `401 Unauthorized` and place the metadata URL in the `WWW-Authenticate` header under `resource_metadata` (RFC 9728 Section 5.1). Implementing one of the two is a MUST for servers in the 2026-07-28 MCP specification. These are the Protected Resource Metadata discovery mechanisms.